xTiles is a plugin in the Claude marketplace, listed at claude.com/marketplace/plugins/xtiles. Its tagline reads "Projects that keep Claude in context". The listing carries an "Add to Claude" link, which opens in a new tab and is how the plugin is installed. Below the link, the listing gives a short description of how the plugin connects Claude conversations with xTiles projects, followed by the names of the plugin's tools.